**Q: For integration tests I want to create a workspace record in Claude Tag, then tear it down over the API. Possible?**

Only the first half. In the Claude Tag API, a beta for Claude Enterprise organizations only, one endpoint can set up a workspace: Set Up Slack Channel. If your organization owns a workspace that isn't set up yet (Claude Tag holds no settings record for it), your first Set Up Slack Channel request for a channel in it sets up the workspace as well. Claude's first use in that workspace has the same effect. No other endpoint sets up a workspace. Teardown isn't available, because no endpoint removes a workspace, so your tests can't reset that state through the API.